Claude Code for GitLab CI/CD, currently in beta, supports three providers so that teams can meet data residency and procurement needs. The Claude API is the SaaS option. Amazon Bedrock offers IAM-based access and cross-region options. Google Cloud's Agent Platform is GCP-native and uses Workload Identity Federation. Picking regional endpoints reduces latency and helps meet data-sovereignty requirements while the team keeps using its existing cloud agreements.